**One review step for ideas, tickets and alerts**

An incident raised by an alert, a newly filed ticket, and a colleague's idea look like separate kinds of input, yet Anthropic's AI-native SDLC playbook treats them the same way. Each one leads to an agent-written proto-spec in Markdown, and the product owner must check and fix that draft ahead of the commit. Work started by an event gets the same review as work started by a human. The file that all three routes produce is `intent.md`.